Rebuilding cloud resources is a chore, so a developer on an invoice-drafting tool checks whether he must before reacting to a rejected workspace save.

His workspace uses an Amazon S3 bucket as customer-owned storage for Enterprise Frontier Safeguards (EFS, beta). The Claude Console dialog lists only one failed check, starting "Another organization's External Storage". An External Storage is Anthropic's record of a bucket. The right response depends on the setting the error is under:

- **Sealed Safety Data storage:** use a new bucket name, with a key and roles of its own, and start again with **Connect storage**.
- **Safety Case and Transcript storage:** contact the Anthropic account team.

His error sits under **Sealed Safety Data storage**, so he picks a new name and sets up a new bucket, KMS key and roles.